A pub-quiz hosting app switches Claude from "give hints" to "no hints" when the final round begins. Its developer is drawing a diagram of every call the app makes and wants to annotate each arrow with the published data handling terms. She assumes that the rule change needs an arrow of its own.

It does not. The feature is mid-conversation system messages in the Messages API: she appends a `{"role": "system"}` message to `messages` after the latest `user` turn, on a supported model such as Claude Haiku 5.5. The data handling terms for this feature name one applicable endpoint, `/v1/messages` with `role: "system"` messages. For those requests, the feature is eligible for zero data retention, with restrictions for Covered Models, and is HIPAA eligible. Her annotation belongs on the existing `/v1/messages` arrow, and it describes only requests that contain such messages.